**How do I look up an existing vault credential from Terraform? And will that hand me the secret itself?**

Use the `anthropic_beta_vault_credential` data source in the Anthropic Terraform provider. It reads a credential that is stored in a vault, but sensitive fields are never returned in responses. You get the credential's descriptive attributes and its authentication configuration.

The provider is installed from the Terraform Registry with `source = "anthropics/anthropic"`, the only official source address for it. It is in public beta, and Anthropic warns that breaking changes may require updates to your configuration as development continues.